When the question is what an organization gets back from Claude Code, three numbers give a quick answer: cost per commit, estimated productivity lift and estimated annual value. They appear in a summary of the organization's usage and cost data, and two of them are labeled as estimates. Owners of Team and Enterprise plans find them in Claude Code analytics by selecting the Value tab.